A design system in Claude keeps a product's colors, type and components together in one place. Setting one up is the recommended way to get Claude Design prototypes that match the product. With it available, Claude builds the clickable screens from the team's own components, such as its real buttons and forms, rather than drawing versions that only look similar.